**Why one rule about past thinking cannot be shared across models**

A team maintains a single integration that talks to several Claude models through the Claude API. One engineer proposes a blanket assumption about what happens to thinking produced earlier. No such universal rule exists, so the assumption cannot be relied on for every model. The team has to look at each model individually, because the model determines which earlier thinking blocks are kept.